Before saving her plant-care adviser, a garden center's developer sketches a bookkeeping table: a generated identifier, a creation date and a counter to bump by hand whenever the advice instructions change.

Claude Managed Agents (in beta, header `managed-agents-2026-04-01`) returns those values itself. Creating an agent, the reusable configuration behind sessions, echoes the submitted settings and adds an `id`, a `type`, a `version` and timestamps. An excerpt of a create response:

```json
{
  "id": "agent_01HqR2k7vXbZ9mNpL3wYcT8f",
  "type": "agent",
  "version": 1,
  "created_at": "2026-04-03T18:24:10.412Z",
  "updated_at": "2026-04-03T18:24:10.412Z",
  "archived_at": null
}
```

The `id` is what she references when starting a session. The `version` is 1 for a new agent and increments each time an update changes the agent, so a real edit to the watering instructions takes it to 2 without any counter of her own.